**The class argument of `MessageAccumulator.message`**

The `message` method on `MessageAccumulator` can take a class, and in that form it gives the typed message for structured output streamed from the Claude API. `MessageAccumulator` is the Anthropic Java SDK helper that builds the final message from streaming events. After the events have been fed in through `accumulator::accumulate`, pass the class that represents the structured result, `BookList` in this example:

```java
accumulator.message(BookList.class);
```

Without an argument, `accumulator.message()` returns a plain `Message`, and it throws unless the stream was read to its end.